Two inputs have to match for Terraform to manage Claude Tag: an organization ID and a key. Both must come from one Claude Enterprise organization, the only kind that can use the beta Claude Tag API. The key is an Enterprise Admin API key, and a check called the organization pin halts the provider when that key is from a different organization. No header setup is needed, since the provider adds `experimental-claude-tag-2026-10-21` itself. The ID goes in the provider block's `organization_id` argument.